Kwame has spent a week reading about how to split documents for a recipe assistant and still hasn't written any code, because he wants to pick the single best method first.

No universal winner exists for this step, which is called text chunking in a RAG (Retrieval Augmented Generation) system. The Claude Academy course "Claude with Amazon Bedrock" says the choice depends entirely on the specific use case and that chunking is often an iterative process. Kwame should start with a simple approach, test it with his own documents and use cases, and then refine it based on the quality of the results.

He has three practical starting points. Character-based chunking works with any document type, sentence-based chunking balances context and meaning for prose, and section-based chunking gives excellent results on structured documents.